**Before shipping, I always re-verify SDK class and API names, since I figure they change between Zoom releases. Does the Zoom plugin's Windows runbook agree, or am I overdoing it?**

It agrees with you. The Meeting SDK Windows preflight runbook in the Zoom plugin for Claude warns that SDK and API names can drift by version, and it says to validate current names against the docs or raw docs before release. For that check it lists two official locations:

- https://developers.zoom.us/docs/meeting-sdk/windows/
- https://marketplacefront.zoom.us/sdk/meeting/windows/annotated.html

It also lists two paths under the heading "Raw docs in repo": `raw-docs/developers.zoom.us/docs/meeting-sdk/windows/` and `raw-docs/marketplacefront.zoom.us/sdk/meeting-sdk/windows/`.